**Q: Once the commercial-legal plugin spots a DPA that's only linked by URL, how do I get it reviewed?**

The `vendor-agreement-review` skill has Claude offer two routes for a DPA (data processing agreement) incorporated by URL. One is to route it to `/privacy-legal:dpa-review` for a separate review, which is available only if the privacy-legal plugin is installed. The other is to fetch the DPA and read it inline before completing the data-protection analysis in Step 3, the term-by-term comparison. If privacy-legal is installed, Claude is told to offer the handoff explicitly. The skill describes `/privacy-legal:dpa-review` as built for DPA work and says it will catch subprocessor, SCC (standard contractual clauses) and breach-notification issues that `vendor-agreement-review` "only flags at the gate."